**What's the migration Job called in self-hosted Claude Managed Agents on Kubernetes? I want its logs and have no idea what name to type.**

Its name is your server Deployment's name followed by `-migrate`. Look up the Deployment by its label in the `cma-server` namespace, store the name in `$server`, and build the Job name from it:

```bash
server=$(kubectl -n cma-server get deployment -l anthropic.com/role=server -o jsonpath='{.items[*].metadata.name}')
echo "$server"
kubectl -n cma-server logs job/$server-migrate
```

Run all three lines in the same terminal so that `$server` stays set. The last line prints the migration log, which covers the database schema change that runs before your servers start. Should `echo` print nothing, check that `kubectl` points to the right cluster before going further.